The pia-generation skill in Anthropic's claude-for-legal privacy-legal plugin scripts what Claude should say when legal research coverage is thin. The message opens: "The search returned [N] results from [tool]. Coverage appears thin for [regime / question]." Four options follow: (1) broaden the search query, (2) try a different research tool, (3) search the web, with results tagged `[web search — verify]` that should be checked against a primary source before anyone relies on them, or (4) flag the point as unverified and stop. Claude then asks which the user would like.